**Splitting a group inventory by origin**

*Need two columns in a report: Claude Enterprise groups our identity provider pushed in, and groups someone built in claude.ai. Guess from naming conventions?*

No guessing is needed. Each group that the Admin API returns carries a `source_type` field. The value `scim` means your identity provider provisioned the group, and `direct` means it was created in claude.ai. Given a Python list named `groups` holding group objects parsed from `GET /v1/organizations/rbac_groups`:

```python
from_idp = [g for g in groups if g["source_type"] == "scim"]
from_claude_ai = [g for g in groups if g["source_type"] == "direct"]
```

Reading groups takes an Enterprise Admin API key with `read:rbac_groups`, or with the read-only `read:org_audit` scope.